**Why a Bash command may not run**

When Claude doesn't execute a Bash command in a GitHub workflow, the permission mode is the place to look. Under `--permission-mode acceptEdits` or `default`, denial is the outcome for most Bash commands that lack an explicit allowance. If no mode was chosen, a command outside every allow rule goes to a safety review, which may stop it. That review belongs to auto mode, the default of Claude Code Action (`anthropics/claude-code-action`).